**Q: Procurement is deciding which vendor we buy Claude through. Which options keep programmatic tool calling on the table?**

Four platforms offer it, each through the Messages API:

- Claude API
- Claude Platform on AWS
- Claude Models on Google Cloud (Anthropic managed)
- Microsoft Foundry (hosted on Anthropic)

Programmatic tool calling lets Claude write code that calls your tools inside a code execution container, and its status is stable on all four. It needs the code execution tool at version `code_execution_20260120` or later, and it works on select models only. Check Claude Mythos needs before you sign: Claude Platform on AWS lists no Mythos model for the feature, and Claude Mythos Preview is listed only on the Claude API. Managed Agents does not offer the feature.